**`onCompleteFuture()` (Anthropic Java SDK)**

`onCompleteFuture()` gives you a future for the end of an asynchronous Claude API stream in the Anthropic Java SDK. Chain it after `subscribe()`, then attach `whenComplete((unused, error) -> ...)`. A non-null `error` means that the stream failed. This approach is an alternative to writing an `AsyncStreamResponse.Handler`, the callback object with `onNext` and `onComplete` methods. In the code, `client` is an `AnthropicClient`, `params` is a `MessageCreateParams`, and `IO.println` comes from JDK 25.

```java
client.async().messages().createStreaming(params)
    .subscribe(chunk -> {
        IO.println(chunk);
    })
    .onCompleteFuture()
    .whenComplete((unused, error) -> {
        if (error != null) {
            IO.println("Something went wrong!");
            throw new RuntimeException(error);
        } else {
            IO.println("No more chunks!");
        }
    });
```